**Which tool entry does each web setting go on?**

Restricting hosts is possible for both web tools in Claude Managed Agents (beta header `managed-agents-2026-04-01`), while localization is specific to search and the content cap is specific to fetch. So `allowed_domains` or `blocked_domains` fits either entry, `user_location` belongs under `web_search`, and `max_content_tokens` belongs under `web_fetch`. These four come on top of `enabled` and `permission_policy`. In the Python SDK, a correctly sorted `configs` list looks like this:

```python
"configs": [
    {
        "name": "web_search",
        "blocked_domains": ["ads.example.com"],
        "user_location": {"type": "approximate", "country": "US", "timezone": "America/Los_Angeles"},
    },
    {
        "name": "web_fetch",
        "allowed_domains": ["arxiv.org"],
        "max_content_tokens": 50_000,
    },
]
```